**Q: Our coding agent runs for hours, and after each compaction I worry about losing exact variable names and why we chose one design over another. Can I steer what the summary holds on to?**

Yes. The `instructions` parameter of the Claude API's `compact_20260112` edit lets you write the summarization prompt yourself and name the details most at risk of being dropped. Compaction summaries tend to keep high-level facts and lose fine specifics, so being explicit helps. An example for coding work is:

"Focus on preserving code snippets, variable names, and technical decisions."

A research agent might instead ask for every quantitative figure with its source and a list of documents read and remaining. Keep in mind that custom instructions replace the default prompt completely, so your text has to carry the full framing of the summary.